**When a Claude prompt needs a second cache breakpoint**

System instructions that rarely change and retrieval-augmented generation (RAG) context that changes daily can be cached separately with two markers. An extra marker also helps when a conversation has grown 20 or more blocks beyond the last cache write, since the earlier entry then falls outside the lookback window. The remaining reason is wanting explicit control of cached content to optimize cost. Only these situations require multiple breakpoints in Claude API prompt caching, which accepts up to 4 `cache_control` breakpoints in a prompt.